Developers preparing to build their own AI agents can learn from implementations that already work in the real world. Examining what makes a successful agent succeed yields insights that carry over to one's own agent development. Anthropic has built two applications that serve as such case studies: Claude Code, its terminal-based coding assistant, and Computer Use, its tools for desktop interaction. Beyond their teaching value, the two are practical tools that are useful by themselves.